**From request body to HTTP headers: what an MCP client mirrors**

A call to a tool named `execute_sql`, whose `region` property is annotated `"x-mcp-header": "Region"`, carries these headers when the argument is `us-west1`:

```http
Mcp-Method: tools/call
Mcp-Name: execute_sql
Mcp-Param-Region: us-west1
```

The first two come from body fields (`method`, and `params.name` or `params.uri`), with `Mcp-Name` added if applicable. For the third, the client checks `inputSchema` for annotated properties, reads each exact path, skips the header if nothing is there, and encodes the value. Model Context Protocol (MCP) clients MUST follow these steps for every `tools/call` request on Streamable HTTP in protocol version 2026-07-28.